"Which account will this job act as if I never name one?" asks the developer of a museum audio-guide generator. She exchanges an identity provider's JWT for Claude API tokens and has been hunting for an account ID to add to the deployment settings before launch.

She can leave it out. In Workload Identity Federation on Claude Platform, the federation rule (`fdrl_...`) evaluated during the exchange determines which service account the minted token acts as. The `service_account_id` field in the `POST /v1/oauth/token` body is therefore optional, and so is the `ANTHROPIC_SERVICE_ACCOUNT_ID` variable that the Anthropic SDK reads.

If she sets either one anyway, the value is a tagged ID of the form `svac_...`, and it must be the ID of the rule's target service account. Supplying another account's ID is not a way to choose a different identity.